Combining two things in one Claude API request gets it refused: charging the request to a customer's linked Claude organization, and using billable code execution features. Say your app adds such a feature to a Messages API call that was already marked for the customer to pay under Linked billing, the beta Claude Platform OAuth feature. The API rejects the call instead of running it, and the status code it returns is 400.